"Never merge; a person reviews and approves" is the rule that keeps humans in control when Claude drafts code from Slack threads. The same instruction limits draft pull requests to small, contained changes, each with a short summary of the change and its testing, and asks Claude to explain and propose a ticket when the work is too big or risky. Before writing code, Claude is to look for an existing ticket, read related code and request missing details or a real example, working one bug or feature per thread. These rules form the "Thread to PR" starter instruction in the Claude Tag guide for startups.